**What comes over without anyone lifting a finger when Claude Desktop moves from a cloud provider to Claude Enterprise?**

Once the administrator has turned the migration on and the user signs in on the same computer, Claude Desktop automatically migrates chats, app preferences, local MCP servers, most desktop extensions, and tasks and projects along with their folders. Chats appear as tasks afterward, so look for them there. Two kinds of folders are left out. Session and project folders that the `allowedWorkspaceFolders` setting excludes don't migrate, and neither do a few system or network folders, although the user can attach most of those system or network folders again. Some desktop extensions are exceptions too, such as those installed from the extension directory.